**Runbook: preparing and starting a model × effort walk on the Claude API**

Scope: an eval-driven search for the cheapest Claude configuration that holds quality, after cache health and the prompt have been checked.

1. **Verify the request parameters.** Compare them with the current API surface. A legacy parameter left in place corrupts later comparisons, so record no results until this is done.
2. **Lay out the grid.** List model tiers as rows by capability, strongest at the top, and effort notches as columns running low to high.
3. **Place the frontier tier.** If a tier exists above the default top row, hold it outside the grid as an extension for probing quality. It has repeatedly cost more than the top row's medium cell. Apply the cost-plausibility screen, a projection of the tier's low-effort cost, to settle its role for this workload.
4. **Register the quality floor.** Write down the minimum passing score before any cell runs.
5. **Estimate the cell count.** Expect roughly tiers plus notches. Three tiers and three notches suggest about six cells against nine for the full grid, and the omitted cells are the expensive corner. On a cheap eval the saving is modest (one measured full grid totalled about $20 all-in), and pre-registrable discipline is the larger return.
6. **Enter at the top-left cell.** Passing cells cluster to the upper right. Follow the lower-left edge of that region, since the cheapest acceptable cell is near it.
7. **Lean on tier, never on effort.** A higher tier at the same effort scored better in every measured pair. Higher effort within a tier improves quality only weakly.
8. **Re-check caching after each step.** Confirm that `cache_read_input_tokens` is nonzero in responses.